**Q: Is Claude Science usage tracked in org analytics?**

It is. The Claude organization Analytics API defines an object called `AnalyticsScienceMetrics`, which holds Claude Science activity metrics for a single user on a given day. Its unit is one user and one day. Other products have objects at the same per-user, per-day level in the Analytics API: `AnalyticsChatMetrics` covers Claude.ai, `AnalyticsClaudeCodeMetrics` covers Claude Code, `AnalyticsCoworkMetrics` covers Cowork and `AnalyticsDesignMetrics` covers Claude Design. For Claude Science, the name to look for is `AnalyticsScienceMetrics`.